# Worked Example: Looking Up Names for a Raw Video Project on Linux

A developer is starting a C++ program with the Zoom Video SDK for Linux and wants to work with raw video at 720P, using heap memory for raw data. The Linux API reference in the Zoom plugin, part of Anthropic's knowledge-work-plugins repository, supplies each identifier the plan needs.

The SDK object comes first. The functions that create and destroy it, `CreateZoomVideoSDKObj` and `DestroyZoomVideoSDKObj`, are provided by `zoom_video_sdk_api.h`. Two more headers supply `IZoomVideoSDK`, the main singleton object, and `IZoomVideoSDKDelegate`, which carries event callbacks for session events:

```cpp
#include "zoom_video_sdk_api.h"              // CreateZoomVideoSDKObj, DestroyZoomVideoSDKObj
#include "zoom_video_sdk_interface.h"        // IZoomVideoSDK
#include "zoom_video_sdk_delegate_interface.h" // IZoomVideoSDKDelegate
```

For the picture size, the developer checks the `ZoomVideoSDKResolution` enum and picks `ZoomVideoSDKResolution_720P`. Four other values were available: the lower `ZoomVideoSDKResolution_90P`, `ZoomVideoSDKResolution_180P` and `ZoomVideoSDKResolution_360P`, and the higher `ZoomVideoSDKResolution_1080P`.

Memory mode is a choice between two values of `ZoomVideoSDKRawDataMemoryMode`. The heap option the developer wants is `ZoomVideoSDKRawDataMemoryModeHeap`, and the stack alternative is `ZoomVideoSDKRawDataMemoryModeStack`.

To see working code, the developer opens the sample that the plugin's reference points to, the GitHub repository `zoom/videosdk-linux-raw-recording-sample` at https://github.com/zoom/videosdk-linux-raw-recording-sample. The same reference names https://developers.zoom.us/docs/video-sdk/linux/ as the official docs and https://marketplacefront.zoom.us/sdk/custom/linux/ as the API reference.